**`limit` on List Federation Issuers**

`limit` is an optional numeric query parameter of List Federation Issuers, the Claude API endpoint at `GET /v1/organizations/federation_issuers` that lists an organization's federation issuers. It sets the number of results per page. The default is 20, the minimum is 1 and the maximum is 100. A request for the largest allowed page looks like this:

```
GET /v1/organizations/federation_issuers?limit=100
```